**Choosing between an agent and a direct request does not narrow model choice**

Whether a team builds on Claude Managed Agents or sends requests to the Messages API itself, Claude can reach Model Context Protocol (MCP) servers that live on the team's private network. Neither route restricts the model, since all models are covered on both, and neither route is more mature, since both are in research preview on the Claude API. The feature behind this access is MCP tunnels on Claude Platform. Tunnels created through the Console are not available as connectors in claude.ai.